**Testing question: if I add or remove a policy while Claude Desktop is open, when do the remote download limits change? The download key itself isn't set.**

The two directions differ. With `remoteFileDownloads` unset, Claude Desktop picks `limited` or `all` by looking for signs of an administrator on the device. When a profile, a policy, or Claude Code's managed settings appear, an open app tightens from `all` to `limited` at the very next download. Going the other way is slower: after you remove every sign of an administrator, the app stays on `limited` until its next launch. The `all` default for devices with no signs applies from Claude Desktop 6.6395.0; earlier versions use `limited` there.